**I'm new to this and need to pitch it to my PI. What do research groups typically use Claude for Life Sciences for?**

Six research and discovery uses are common. Groups synthesize data from multiple sources for advanced analysis and hypothesis generation. They produce literature syntheses with citations, drawing on abstracts and full papers. They optimize protocols by combining literature, existing successful protocols and experimental best practices. They process single-cell data with automated cell population identification. They generate experimental designs informed by the literature. Finally, they speed up figure creation, interpretation and analysis with automated visualization.